To see upcoming work and set aside time for it, a user can tell Claude: "Show me any Trello cards due this week and book focus time on my calendar to get them done." This prompt appears in the Claude marketplace as an example of getting a clear view of one's workload and scheduling time to complete it. It is one of the listed uses of the Trello connector on Claude.